**Progress update: a remark carried in a `thinking` block**

A progress update, on the Claude models that produce one, is a remark Claude makes before a tool call that the Claude API delivers inside a `thinking` block. Only some models do this. Otherwise the remark is a `text` block. A sentence such as "I'll look up that flight now" can therefore sit in either block type when thinking is combined with tool use.